**Reusing an answer that isn't written in any doc**

A recurring question sometimes has no written policy behind it, and each new asker waits for someone on the marketing team to reply in Slack. One saved message ends the waiting. After a teammate explains, say, that conference sponsorships have a $5,000 cap and need the events lead's approval, post that answer following the words `@Claude remember for this channel:`. Claude can then supply it to whoever asks next in that channel. The Claude Tag feature that stores the answer is channel memory.